A ceramics factory validated its kiln-scheduling assistant on Claude Opus 4.6 and doesn't want to change models this quarter. Now the developer is asked to let the assistant operate the kiln vendor's desktop panel, and she plans to use the newest declaration she has seen, `computer_toolset_20260801`.

On Claude Platform the feature is the computer use tool, but that toolset isn't an option for her model. Claude Opus 4.7, Claude Opus 4.6, Claude Sonnet 4.6 and Claude Opus 4.5 support computer use only through the `computer_20251124` tool version, and that version requires a beta header. The beta headers listed for the computer use tool are `computer-use-2025-11-24` and `computer-use-2025-01-24`.

Staying on Claude Opus 4.6 therefore means declaring `computer_20251124` and sending its beta header. Using the toolset, which needs no beta header, means switching to a model that accepts it, such as `claude-opus-5-6`.